**Signing up before querying Zoom with GraphQL**

Access to Zoom data over GraphQL begins with a signup at https://beta.zoom.us/key/GRAPHQL, because the feature is still in beta. A developer planning to replace REST calls should also expect gaps, since some Zoom REST endpoints have no GraphQL equivalent yet. Both conditions apply to the Zoom GraphQL API as it is described by the partner-built Zoom plugin, whose rest-api skill in Anthropic's knowledge-work-plugins GitHub repository carries a reference file on that API.